One hour is Anthropic's estimate for an exercise it says often pays off: handing a project's lockfile to a large language model, asking it to identify overlapping dependencies, and asking what migrating and consolidating them would involve. The motivation is that big codebases usually pile up libraries with the same purpose, for example more than one JSON parser or HTTP client, which widens attackers' opportunities without adding function. The advice appears as "Check your dependencies for redundancy" in Anthropic's "Preparing your security program for AI-accelerated offense."